Changing top-level effort mid-session on the Claude API invalidates the cache, which is a problem when a sweep of effort levels shows that only some tasks benefit from deeper thinking. The goal is cheap routine turns, stronger hard turns and an intact cached prefix. Reaching it requires a decision rule (the known task type, or a classifier that adds its own expense and errors) and an eval run to confirm the tradeoff. The mechanism that preserves the prefix is per-message effort, usable only where it is accepted.